**A chain that only grows at its end**

Think of a server-held Claude conversation as a chain of responses in which only the last link accepts a new one. After three exchanges, the fourth request names the third response's `id`, carries only the messages added since that response, and uses up that `id`. The fifth request must then name the fourth response. On the Messages API this is written as follows, with the beta header `message-threads-2026-08-12`:

```json
"thread": {"type": "continue", "previous_message_id": "<previous response id>"}
```

That append-only, one-use-per-`id` behavior defines the continue request of a message thread (beta).